**Q: What is the Juicebox plugin in the Claude marketplace?**

Juicebox is a plugin listed in the Claude marketplace on claude.com. Its listing sums it up in one line: "Launch sourcing agents and get candidate and usage insights from Juicebox in Claude." The plugin therefore has two jobs. One is launching Juicebox's sourcing agents, which find candidates, from inside Claude. The other is bringing insights about candidates and usage from Juicebox into Claude. The marketplace page for Juicebox carries an "Add to Claude" link.